Technological Complexity is the second component of the Production Lens in Claude Academy's AI Fluency for Creative Work course. It describes how technology acts on the production constraints, which are the baseline costs of making creative work: Time, Effort and Resources. The Production Lens lesson aims for learners to be able to explain this concept, including how technology rearranges constraints rather than simply removing them.